**Two of our endpoints both let Claude run code in Anthropic's sandbox, yet finance says only one should be budgeted for execution time. How can that be?**

Compare the tool lists. The price of the code execution tool on the Claude API depends on what else is in the request. If a request includes `web_search_20260209` or `web_fetch_20260209`, or a later version of either, code execution adds no charge, and you pay only the standard input and output token costs.

A request with neither tool is billed by execution time, which is tracked separately from token usage. That billing has a 5-minute minimum, a monthly allowance of 1,550 free hours per organization, and a rate of $0.05 USD per hour, per container, beyond the allowance. Most likely one endpoint carries a qualifying web tool and the other doesn't.